# Briefing for a new administrator: inheriting a paused subagent (Kubernetes, Python SDK)

You are taking over a self-hosted Claude Managed Agents deployment on Kubernetes in which one agent is paused. A pause interrupts an agent's running sessions and refuses new work. Three duties concern the sessions' `/workspace` volumes.

**Look for coordinators.** A coordinator is an agent that uses another agent as a subagent. Pausing the subagent alone does nothing to protect the coordinator's volume. The coordinators to pause are those whose sessions name the agent in `agent.multiagent`. Their sessions are absent from the list of the agent's own sessions, so they need a separate search.

**Find out which release is installed.** Retention on Kubernetes is set by `dispatcher.retentionDays`. If the cluster isn't on the latest release, check whether that setting can delete files during a pause.

**Reset idle time before you unpause.** Idle time can keep counting through a pause. As an administrator, you reset it by sending an update session request without any changes to each session that is idle or `paused`. In Python, a loop over the agent's idle sessions does this:

```python
client = Anthropic()

for session in client.beta.sessions.list(
    agent_id="agent_local_011CYm1BLqPXpQRk5khsSXrs", statuses=["idle"]
):
    print(session.id, client.beta.sessions.update(session.id).updated_at)
```

The update call takes only `session.id`, and the loop prints the `updated_at` value that comes back. Start it only after the agent has reached `paused`, and make it the last step before the unpause request.